**Q: Which env var does `ant` look at for admin credentials? I was guessing there's a special admin-only one.**

It depends on the credential type. When Admin API support reached the `ant` CLI and the Claude client SDKs (Python, TypeScript, C#, Go, Java, PHP, and Ruby) on August 26, 2026, they read from two variables. An Admin API key goes in `ANTHROPIC_API_KEY`. An OAuth token with `org:admin` goes in `ANTHROPIC_AUTH_TOKEN`.

```bash
# Admin API key
export ANTHROPIC_API_KEY="<your Admin API key>"

# or an org:admin OAuth token
export ANTHROPIC_AUTH_TOKEN="<your org:admin token>"
```

The same pairing applies to SDK code calling the Admin API under `client.beta.organization`: key in the first variable, token in the second.